**Why a memory version comes back with four `null` fields**

A developer who fetches an entry from a memory's history in a Claude API memory store (beta) may get a successful response in which `content`, `path`, `content_size_bytes` and `content_sha256` are all `null`. That is how the API presents a memory version after redaction. The retrieval does not fail, so code that reads versions should be ready for `null` in those four fields. The `redacted_at` field confirms whether the version was redacted.